**Worked example: a session with the Flint plugin**

Suppose a developer looks after sites for two organizations, both connected to Flint, an AI website builder. She installs the Flint plugin from the Claude plugin marketplace and wants to revise one of those sites.

Her first step after installation is authentication. She runs `/mcp` and selects "Authenticate" for Flint. The plugin's link to Flint's platform runs over MCP, and through it she can create pages, update content, redesign sections and publish sites while staying in her terminal.

Next she finds the site. The plugin lets users view sites across multiple connected organizations, so she can see the sites of both organizations.

She has two edits in mind, and the plugin allows several changes to be queued at once, so she submits both:

```
Update the hero section to say 'Welcome to the Future'
Add a contact form with name, email, and message fields
```

Neither request spells out how to build anything. That follows the advice in the plugin's listing, which says that describing goals and intent gives better results than technical specifics and claims that Flint excels when it has creative freedom. If she had a required color or a preferred layout, she would state it, since the listing invites specific constraints when a user has them. She could also supply a code example or reference material.

Deployment to production happens when she is ready for it.